An SDK client for Claude Platform on AWS can pick up its workspace and region from the environment on its own. Suppose the workspace has the ID `wrkspc_01AbCdEf23GhIj` and is bound to `us-west-2`. Exporting two variables makes both values available:

```bash
export AWS_REGION='us-west-2'
export ANTHROPIC_AWS_WORKSPACE_ID='wrkspc_01AbCdEf23GhIj'
```

The region goes in `AWS_REGION`, and the ID belongs in `ANTHROPIC_AWS_WORKSPACE_ID`.